Anthropic's article "Don't let infrastructure slow down your agent build" gives four examples of when a team might not ask for the full agent infrastructure up front. The first is when it is still deciding whether the use case is worth it. The second is a single model call with no tools, where a spreadsheet of inputs and expected outputs and a short script are enough. For an agent that only reads static documents, Anthropic recommends one of its agentic products, like Claude Code. For an early win with low security and compliance risks, scheduled tasks in Claude.ai or other simple workflows or agents can achieve a lot.